Anthropic's May 15, 2026 article "Deploying Claude across the legal industry" argued that legal work was getting more demanding. It gave two reasons: matters were more complex, and clients expected faster turnaround times. The article went on to claim that the firms and legal departments pulling ahead were the ones embedding agentic AI into how their lawyers actually practice.